**Paging, rebinding and stopping a run in Claude Code lists**

To stop a workflow run from its list in Claude Code 2.1.281, released September 23, 2026, a user put the pointer on the run and pressed `x`. Getting to the right row became easier too, with Home/End, PgUp/PgDn, j/k and mouse input all accepted, and with arrows that respected `select:previous` and `select:next` rebinds. The stop key belonged to `/workflows`, while the navigation improvements applied to both `/workflows` and `/mcp`.